Anyone who wants to hear from the teams behind Claude can replay recorded conversations with them, together with recorded keynotes and demos. All of this material was captured at Anthropic's developer conference, at the event held in San Francisco in 2026. The conference is named Code w/ Claude, and that event is known as Code w/ Claude 2026 San Francisco.